**Organization settings > Git providers**

**Organization settings > Git providers**, at claude.ai/admin-settings/source-control, is the page on Claude Team and Enterprise plans that shows which GitHub organizations are linked through the Claude GitHub App. The links aren't specific to one product: Claude Code, Claude Tag, and Claude Security share them. Opening the page takes either an Owner role or the Claude Ship Admin permission in the Claude organization.